The ranges labeled inbound on Anthropic's IP addresses page are the ones that a Claude Enterprise MCP tunnel stack needs when your network filters by IP address. They apply to the stack's connections to Anthropic. The label and the rule direction differ: the page lists the ranges as inbound, while the firewall rule on your side allows outbound TCP 443 to them.